Dmitri freelances for a museum and has a ticketing app sitting in a Git repository. The museum runs two Kubernetes clusters on Ankra, and he needs the app running on both. He has not written any container or pipeline files.

The Ankra plugin for Claude includes the `ankra-applications` skill, which takes source code from a Git repository to a running deployment on one or many Ankra clusters. Deploying to both museum clusters is therefore within its scope.

The skill covers registering an application and the files that are generated for it: the Dockerfile, the chart and the pipeline file for Ankra Pipelines, found at this path:

```
.ankra/pipeline.yaml
```

For Dmitri, the route runs from registering the ticketing app, through those three generated pieces, to a running deployment on each cluster.